**Troubleshooting Claude Desktop v20.12914.0 (2026-12-31)**

This version bundled Claude Code 2.1.358. The first entry is general, and the others apply to third-party (3P) deployments.

**The Code tab's terminal and `!` commands don't work on Windows 10.** Ask whether the computer had repeated blue screens. On some Windows 10 computers, after 2 blue screens with stop code PAGE FAULT IN NONPAGED AREA within an hour, Claude started in another way for 90 days, which may avoid a known cause. The terminal and `!` commands didn't work during that time.

**Saved sign-ins are missing from the built-in browser, or SSH work ended.** The Mac's keychain or Windows' secure storage may have failed to open. In that state, sign-in worked until the user quit Claude, but some features didn't work, work over SSH could end, and the browser lacked its saved sign-ins. On a Mac, try Restart Claude first, since the keychain may then open.

**A call to a local MCP server failed when the server asked a question.** The release added forms from local servers in `managedMcpServers`, letting users answer a server's question during a call. The first such call could fail. Each session that used the server then ran its own copy, so for a server that can run only once at a time, block the tools that ask in `toolPolicy`.

**A plugin file is only a placeholder, or the plugin won't install without Git.** Plugins from an organization's Git marketplaces began installing on computers without Git, except when the marketplace's `credentialKind` was `userGit`. Files kept in Git LFS arrived on those computers only as placeholders.